The **Agent** dropdown menu in the **Create session** dialog box has to be set to **Create new agent** whenever you want to attach a tunneled MCP server. The dialog box, opened from the Claude Console's Sessions page at `platform.claude.com/sessions`, can add MCP servers only to a new agent. After making that selection, enter a name for the agent in the **Name** field. This is part of using an MCP tunnel (research preview on Claude Platform) with Claude Managed Agents.